A QA analyst counts the tasks in an example's test file, finds nineteen, and then notices that the recorded results beside it cover fewer. She wonders whether some results went missing. They did not. In Anthropic's `anthropics/single-agent-loop-kit` repository, the support-desk example's eval, `evals/golden.jsonl`, has grown since the recorded run.

When the run in `examples/support-desk/example-run/` was made on 2026-10-08, the eval had twelve tasks, t01 to t12, and the run is scored on those twelve. The eval has nineteen tasks now. Tasks t13 to t19 were added afterwards and were not part of that run. In the current file, t01 to t12 cover each domain of the made-up Tamberwick Home support desk, while t13 to t19 are tagged `break-check` and exist to notice a change breaking something. The analyst should read the recorded scores as covering t01 to t12 only.